A scientist who wants an answer from a major open scientific database can ask in plain language and let Claude write the query, run it against the source of record and return results with provenance. This works through a library of pre-built Python skills in Anthropic's Claude Science app, which cover certain such databases and apply only if enabled. Settings in Claude Science is where details on network domains, connectors and skills appear.